**Q: Planning a sprint. How much work is each custom UI option in the Zoom Meeting SDK for Windows?**

The Meeting SDK (Windows) skill in the partner-built Zoom plugin of anthropics/knowledge-work-plugins compares three options. SDK-rendered, where the SDK draws the video, needs minimal rendering effort, has low code complexity and low CPU use (the SDK uses D3D), and takes hours to implement. Self-rendered, where you draw raw frames yourself, means high rendering effort and high complexity, uses more CPU unless GPU-accelerated, and takes days. Hybrid, which combines the two, is rated medium on rendering effort, CPU usage and code complexity, with implementation time given as hours plus targeted raw data work.